An integration that pulls reports from `/v1/organizations/usage_report/messages` should identify itself, because that helps Anthropic understand usage patterns. The endpoint is part of Claude Platform's legacy Usage and Cost API for Claude Console organizations, whose recommended replacement for new work is the beta Usage and Cost Analytics API. Identification is done with the User-Agent header:

```bash
curl "https://api.anthropic.com/v1/organizations/usage_report/messages?\
starting_at=2025-01-08T00:00:00Z&\
ending_at=2025-01-15T00:00:00Z&\
bucket_width=1d" \
  -H "anthropic-version: 2026-10-21" \
  -H "x-api-key: $ANTHROPIC_ADMIN_KEY" \
  -H "User-Agent: YourApp/1.0.0 (https://yourapp.com)"
```